Plan authoring with Conquest in Claude is supported by three tools that share the prefix `get_plan_authoring_`. Their names point to context (`get_plan_authoring_context`), current data (`get_plan_authoring_current_data`) and entity instructions (`get_plan_authoring_entity_instructions`). Two other tools, `get_service_health` and `get_conquest_context`, come from the same Claude marketplace plugin, which is the Conquest MCP Server.